**I already chat with Claude all day and it helps. What would working "agentically" add that I don't have?**

In a chat you direct every step, which means the AI saves you time only while you are there. That is how Claude Academy's AI Fluency for Scientists (beta) course frames the limit. Its part called "Learn to work agentically" shows how to hand over a whole workflow and how to know whether you can trust the result. You come out of it with two things: a tested skill that does part of your work the way you would, and an agent that reports on your field every week.